**Q: I run an app through RelayOrb and a few reservations are sitting in a held state. Am I right that the relayorb part of the Claude plugin covers troubleshooting that, or is it only for initial setup?**

You're right: diagnosing held reservations is one of the stated purposes of the relayorb component in the RelayOrb plugin for Claude. The marketplace listing gives it four tasks in total. It is for setting up RelayOrb model routes, for configuring app rates and spending limits, for diagnosing held reservations, and for recording or replaying a local stdio MCP (Model Context Protocol) server. The recording and replay task is described specifically for a local server that uses stdio.